Dynamic workflows, the Claude Managed Agents feature for jobs that split across several agents or have many pieces, carry a token cost for each participant. Every agent in a workflow run uses tokens, which is why the session needs a budget. They should stay off for simple jobs and in cases where the agent's cost has to be kept down.